**Getting plugins from a catalog outside the organization**

Claude for Government users who want plugins from other sources can connect a catalog of them to Claude Desktop, as long as administrators have permitted it. Such a catalog is called a plugin marketplace. Two factors decide whether the catalog actually downloads: the agency's network and the administrators' settings. To add it, the user goes to **Plugins** and selects **Add > Add marketplace**.